A public library system's developer compares the Claude Tag settings that his API scripts manage with the ones branch staff can save on a channel. Some have no counterpart in the API, and he wonders whether turning on the lock will strand them.

It won't. Under Claude Tag read-only mode, a Claude Tag setting that the Claude Tag API doesn't manage can still be changed by hand. An organization owner can change it, and so can other people who can save it on a channel. His rollout note can say that those settings stay editable for these people. One side effect deserves a line in the note: saving an allowed setting on a channel can set that channel up, so it appears in the API's list of channels. The API is in beta and serves only Claude Enterprise organizations.